**Campus-wide Claude access at three institutions**

Champlain College, Northeastern University, and the London School of Economics and Political Science had campus-wide access when Anthropic launched a version of Claude made for higher education institutions. New programs for students and a feature named Learning mode were part of the same launch. That higher education version is called Claude for Education.